**Keeping tool calls out of the main Claude Code conversation**

Some work in Claude Code involves many tool calls that would take up room in the main context window. Running that work in a separate context window, with only a summary returning to Claude at the end, is what subagents provide. There are two starting points. When the work needs the conversation up to now, the kind of subagent that receives a copy of it is called a fork. Any other subagent begins fresh, without that copy. In both cases the tool calls never enter the main context.